Signing provider contracts about 50 times faster than a human team managed in 2025 was the result that the health insurer Curative reached with a hierarchy of agents built on Claude. The company's technology consists of a bespoke claims system alongside Claude Code and the Claude Platform. Camy Pearson and Michael Segner told this story for Anthropic on November 10, 2026, as an entry in the "How startups build with Claude" series, under the title "How Curative is building a national provider network with agents on Claude."